Short on time, a senior partner is asked which security should stand in for a holding the risk platform couldn't identify. He types back, "You choose."

The `/pre-meeting` skill in Anthropic's Claude for Financial Advisors plugin does not count that as naming a proxy. "You choose" authorizes a substitution without making it, and deciding which security stands in for another is a selection judgment the skill doesn't make. The proxy also sets the base that every risk, scenario and concentration figure in the Portfolio Review part of the prep is read against. Claude is told to put the choice back to him: what the security search returned, what each candidate is, and that excluding the position needs no pick at all. If he presses again, Claude says this plainly and asks again. The position stays unresolved until he names a security or excludes it.